A craft brewery's software marks a batch as cleared for bottling whenever it sees an answer to the agent's `taste_signoff` call in the event stream. One batch was cleared while the head brewer was on holiday.

On Claude Managed Agents with async tools (sessions in which the agent keeps working while calls run), a `user.custom_tool_result` event has three possible authors. Your client is one. The server is another: it writes an error result when it closes a call. A script is the third, if its calls can use a credential that the API accepts for sending results.

The event therefore proves nothing about approval. A result that shows up before you send yours isn't yours, and for a later one the call ID doesn't reveal who wrote it. Record the brewer's decision in the brewery's own code, and have the bottling step check that record.